**Briefing: the Mollie plugin for Claude**

Mollie has a plugin listing in the Claude marketplace on claude.com, where an "Add to Claude" link accompanies the entry. The listing sums up Mollie's scope in one line: "Online and in-person payments, subscriptions, funding, reconciliation, and fraud prevention – so growth never means more providers."

The component that the listing describes is the Mollie MCP server. In the listing's words, this server "turns the Mollie API into a toolkit AI agents can use fluently". The toolkit is a set of named tools, and the listing assigns it two kinds of work.

1. **Acting on Mollie data.** Through the server, AI agents can handle three areas: payments, subscriptions and account data.
2. **Answering questions.** The listing says that the server can instantly search Mollie's documentation and support library, so that accurate answers are available on demand.

Both descriptions are the listing's own claims about the server.

Most of the tool names point to money movement or billing, such as `CreatePayment` and `CreateSubscription`. Three tools fall outside those groups:

- `CreateWebhook`
- `GetOrganizationDetails`
- `GetClientDocs`

The listing gives these tools by name only, with no parameters or return values. A reader who is evaluating the Mollie plugin can therefore learn from the marketplace entry which operations are named, but not the inputs that each operation takes.